**Someone told me the initiating-coverage skill even cares whether the report says "vs." or "versus". True?**

True. The writing-quality items in the report checklist of the initiating-coverage skill (Task 5, in Anthropic's anthropics/financial-services repository) tell Claude to use "vs." instead of "versus". The same group asks it to lead with numbers rather than generic statements, quantify everything, give specific examples, keep a professional tone throughout, and leave no typos or grammatical errors. One of the skill's own examples shows several of these at once: "EBITDA margin expanded 500bps to 30% vs. 25% in FY2023" is correct, while "EBITDA margin expanded versus the prior year" is incorrect.